Suppose an application already holds OpenID Connect tokens and you want a self-hosted Claude Managed Agents server to take them. First confirm that those tokens are sent nowhere else, since whoever possesses one can present it and be accepted. If that holds, put the application's client ID in `audiences`, the required list of permitted `aud` claim values in the issuer's `auth.issuers` entry.

```yaml
auth:
  issuers:
    - name: corp
      issuer_url: https://login.example.com
      audiences: [my-app-client-id]
      roles:
        - group: engineering
          role: developer
```